Priya runs a small financial advisory practice. A colleague at a hedge fund forwarded her something Anthropic had written about using AI in finance, and she wondered whether it was meant only for large trading shops or whether it applied to someone like her.

It does apply to her. Anthropic's guide "The AI investment firm" names its audience as investment and trading firms and lists who counts: hedge funds, systematic managers, market makers, digital-asset firms, private equity and private credit firms, venture capital firms, wealth managers, and financial advisors. Financial advisors and wealth managers appear on that list alongside market makers and hedge funds, so the guide addresses both Priya and the colleague who sent it. The same holds for a venture capital partner or a private credit team.